A corporate trainer named Devin builds slide decks and handouts for new sales hires. His habit with any drafting tool is to set aside an afternoon for cleanup, because he expects a missing slide or a handout that skips a point.

For work that ends in a finished file, Devin can choose Claude Opus 5.5 in Claude Cowork. Opus 5.5 is stronger at producing its own document and slide output and at reviewing that output, so the files it creates come back more complete and correct on the first pass.

He sets the model picker to Opus 5.5, attaches the page he is working from and his learning objectives, and states his rules for each version. Adding a line that asks Claude to list what it changed and left out gives him a short list to review.